**Q: Before I hand out Claude Viewer widely: what actual content can someone pull with it?**

Viewers can retrieve stored content as well as descriptions of it. In Claude Models on Google Cloud (Anthropic managed), `roles/claude.viewer` holds every `get` permission on workspace resources, and several of those cover downloads:

| Permission | Content route it authorizes |
| --- | --- |
| `files.get` | `GET /v1/files/{file_id}/content` |
| `messageBatches.get` | `GET /v1/messages/batches/{message_batch_id}/results` |
| `skills.get` | `GET /v1/skills/{skill_id}/versions/{version}/content` |

Each permission authorizes the metadata route and the content route together. `files.get`, for instance, allows reading a file's metadata and downloading the file. Anyone with Claude Viewer can therefore fetch uploaded files, batch results and the content of skill versions, although the role can't create or delete any of them.